**Q: I'm new to this API. Does anything get logged when somebody pulls an export of Claude Code's network activity?**

It does. The Compliance API activity feed, served at GET `/v1/compliance/activities`, includes an activity of type `ccr_agent_proxy_network_events_listed`. It records that a Claude Code network activity export was accessed for a given hour.

The `hour` field gives the hour that was exported. It is in UTC, uses date-time format, and is optional and nullable, so your code should handle its absence. The boolean `failed` is true when the export request did not complete successfully. Check that flag before counting an entry as a completed export. To list only these entries, pass the type in the `activity_types[]` query parameter.